Luis, a freelance developer, added his client's design tool to Claude Code, saw a line starting with `Added`, and took it as proof that the tool was reachable. He was surprised later when Claude couldn't use it.

Both `claude mcp add` and `claude mcp add-json` print an `Added ...` line on success, but the line confirms only that the configuration for the MCP (Model Context Protocol) server was written. Checking the connection is a separate command that takes the server's name:

```bash
claude mcp get <name>
```

Luis runs that after each add to see whether Claude Code actually connected.

A problem writing the configuration looks different. In that case the add command prints a `was not saved` message or a `may not have been saved` message instead of the `Added ...` line.